**Where do I generate an Agent Proxy key, and can I come back later to copy it?**

You can't come back for it, because the key appears only once. Have the key script `/usr/local/sbin/save-agent-proxy-key` already waiting at its `Agent proxy key:` prompt on the proxy's VM.

On claude.ai, with permission to manage your whole organization, go to **Organization settings > Cloud environments**, open your self-hosted environment, and select its **Configuration** tab. Under **Agent proxy keys**, click **Issue agent proxy key**, then give the key a label and a lifetime. Enter it into the script right away, skip the dialog's next steps, and look for `Saved`. Don't print the key file, and replace the key before it expires.

The self-hosted Agent Proxy is in public beta. Before an environment's first key, update all its runners to Claude Code v2.1.352 or later.